# What the Skill 9 Meta-Framework Claims and What It Asks

Problem selection is the subject of the scientific-problem-selection skill, part of the bio-research plugin in Anthropic's knowledge-work-plugins GitHub repository. Its reference file Skill 9 (Meta-Framework) ties Skills 1-8 into a single workflow that runs from ideation through execution planning.

The Meta-Framework rests on a stated view of how scientists should spend their finite time. In its view, choosing the right problem is the highest-leverage work in science, and "The investment in systematic planning pays dividends for years." These are the framework's own claims about its value.

In its closing passage, the Meta-Framework calls the complete workflow substantial and notes that each step builds on the last. It puts the effort at roughly 2 weeks of intensive planning. In return the researcher gets comprehensive documentation, clear decision criteria, communication materials, and living documents for ongoing guidance. Living documents are files such as the decision tree and the risk matrix that stay in use and are updated during the project. The outcome that the framework marks as most important is not a file. It is knowing that the problem was well chosen and rigorously planned, a confidence that it calls "priceless."

To turn this into action, the Meta-Framework ends with a getting-started plan divided into four time horizons: this week, this month, this quarter and this year. Each horizon lists four steps. The week and the month concern planning, while the quarter and the year concern carrying out the project.